Questions can work for either side in a sales conversation. A seller can raise some early to bring out its advantages, asking how the prospect handles an area where the rival is weak, how much a capability the rival lacks matters, or whether a risk the seller's product mitigates has been considered. A rival may likewise prompt the prospect to put questions to the seller, so answers are prepared in advance. The battlecard in the competitive-brief skill of Anthropic's marketing plugin calls the first kind "Landmines to Set" and the second "Landmines to Defuse."